**Clearing per-session directories when a session ends**

By default, a Claude Code self-hosted runner keeps each session's config directory, uploaded files and session directory on disk after the session is over. You can have the runner delete them at session end instead, within limits. If the runner is killed before the cleanup step, the directories remain. The canonical clone stays in every case, as does anything the session wrote in other places on the host, the temporary directory being one example. To turn on this best-effort cleanup, start the runner with `--remove-session-state`. Self-hosted environments are in public beta for Team and Enterprise plans.